`go install` builds the `ant` CLI, the tool for signing in to the Claude API, from source. It requires Go 1.26.11 or later.

```bash
go install github.com/anthropics/anthropic-cli/v2/cmd/ant@latest
```

The binary lands in `$(go env GOPATH)/bin`. Add that directory to your `PATH` if it is not there yet:

```bash
export PATH="$PATH:$(go env GOPATH)/bin"
```